**Am I right that Mantic only gives Claude two or three tools, basically a search and a forecast lookup?**

No, the set is much larger than that. The Mantic listing in the Claude marketplace names 24 tools. A search tool (`search`) and a forecast lookup (`get_forecast`) are both among them, but the list spans five areas: forecasts, drafts of forecasting questions, scenarios, dashboards and search. Grouped by name, nine of the tools concern forecasts, six concern question drafts, four concern scenarios, and five concern dashboards and search. Examples from the other groups include `create_question_draft`, `propose_scenarios` and `list_dashboards`. Mantic's tagline on the listing is "Explore judgemental forecasts".